**How do I find out which of Anthropic's checks my Cloud Storage bucket failed? All I noticed was a 400.**

Read the error's details. For customer-owned storage on Google Cloud Storage in Enterprise Frontier Safeguards (beta), a failed check makes the Admin API's activate request return a 400 with `error.details.error_code` set to `storage_verification_failed`. The guidance is in `error.details.failed_checks`, where each `message` says what to do.

Follow every `message`, then send the activate request again. If the fix meant rerunning `terraform apply`, wait 10 minutes before you resend. There is one exception to resending for the same record: a `message` may tell you to create new External Storage, which is Anthropic's record of your bucket. In that case, activate the new record instead of the old one.